Someone who wants Claude's help with Reddit Ads can find a plugin for that purpose in the Claude marketplace on claude.com. Its listing counts nine skills and describes them as read-only, covering tasks such as auditing Reddit Ads and reviewing targeting. The plugin is called Reddit Ads Optimizer – Automations.app, and it can be added to Claude from its marketplace page.